Claude is still busy in a crossword app studio's abandoned "holiday puzzles" workspace, and the developer wonders whether to wait for that work to end before removing the whole thing. The workspace is a project in the new projects experience, where Claude coordinates tasks in remote sessions, inside a Claude Enterprise organization.

The Compliance API's Delete project endpoint handles this case: a session that is running stops when the project is deleted. Once the call succeeds, the API no longer returns what was deleted, and the stored content is then erased. There is no recovery window, so anything worth keeping must be exported first.

Erasure has exceptions. Some remote sessions can remain, some scheduled tasks can keep running, and published artifacts remain. A session can also block the call with 409, such as a thread connected to the owner's computer. The key needs `delete:compliance_user_data`.